**Does pausing an agent on self-hosted Claude Managed Agents cancel MCP calls, custom tools, and web access?**

Not reliably. An MCP or custom tool call that was already sent can complete, even when the session history lists it as interrupted. Your own application is also able to start a custom tool call while the agent's status is `paused`. For these calls, shut down your application and look at the records that the tool itself keeps.

Two more activities can continue. MCP tool listings can retry, and web searches and fetches can run without showing up in the history at all. Here too, check the tool's own records to find out what happened.